**A task marked failed after a routine reboot**

Mei, a data analyst, restarted her laptop at lunch while Claude Code was rewriting a reporting script in a background session, a conversation that runs with no terminal attached. Afterwards the row read as failed, and she was about to retype the whole request from memory.

She doesn't need to. In agent view, the research-preview screen opened with `claude agents`, a session that was running at shutdown, wasn't waiting on her input, and last made progress within 48 hours shows as failed. Its conversation is saved. If she attaches to the row to enter the full conversation, or replies to it, the session restarts from that saved conversation.

To have the interrupted work picked back up, she sends the session a reply asking it to continue, such as "continue rewriting the reporting script."